Can a Python tool loop adjust a setting like `max_tokens` and still let the SDK handle the conversation? Yes. The beta tool runner in the Claude Python SDK keeps appending Claude's message and the tool result after this kind of change, unlike `append_messages()`, which makes history your responsibility. The method to use is `set_messages_params()`:

```python
runner.set_messages_params(lambda params: {**params, "max_tokens": 2048})
```